To know whether pairing two Claude models is worthwhile, a developer needs a full score-versus-spend curve for a single model, since the pairing has to beat all of it. The curve comes from running each model tier at multiple effort levels, beyond the default. Its inputs are a handful of production-log tasks in real-traffic proportions, each with an outcome check (did tests pass, did the ticket close, is the row count right) and a recorded cost. These are steps one and two of Anthropic's workload measurement method.